While reviewing API output, an engineer at a podcast hosting service spots a value that nobody on the team wrote. Their transcript-tagging agent's custom tools now come back marked `always_allow`. The team deploys this agent with the `ant` CLI, and a release is due tomorrow.

The value comes from a change to Claude Managed Agents on December 9, 2026, when custom tools gained permission policies. A policy such as `auto` has the server check each call, and `always_ask` lets you approve each one. For a custom tool that has no policy, API responses now display `always_allow`.

Because the responses changed, update the `ant` CLI first, and only then run the next deployment:

```bash
ant apply
```

The same order applies to any copy of `ant` that the team's release pipeline uses.